Dmitri's team has a `PreToolUse` hook configured on the Edit tool in Claude Code. He asks Claude to fix a heading on a status page that it published earlier as an artifact, and the Artifact tool result reads:

```text
Refusing to apply edits to <path>: a hook is configured for file edits in this session, so a publish can't apply edits here. Edit the file, then publish it without edits. Nothing was published.
```

Claude had attempted a one-step update, which is a small change to the artifact's file included in the publish itself. Claude Code doesn't allow one-step updates while the session has a `PreToolUse` hook or a mod on `Edit` or `Write`. Dmitri lost nothing: no publish took place and the file is unchanged. The message points Claude to the permitted sequence, which is editing the file first and publishing it afterward.